Maven Bio is a plugin listed in the Claude marketplace on claude.com. Its listing summarizes the coverage in one line: "Biopharma catalysts, pipelines, trials, deals, and the citable primary sources behind them." The description names four biopharma subject areas and adds the original documents that can be cited to support what is said about them. The listing includes an "Add to Claude" link.